`dpa-review`, the Data Processing Agreement review skill in the privacy-legal plugin of Anthropic's claude-for-legal repository, tells Claude to edit at the smallest possible granularity when marking up a contract. Its premise: "A redline is a negotiation artifact, not a rewrite." The skill reasons that replacing a clause wholesale is aggressive, forces the counterparty to re-read the whole clause, and discards the parts of their drafting that were fine. Surgical redlines, by contrast, signal "we have specific asks" and are faster to read, understand and accept.